A freelance media buyer has a client launching a cooking course. The launch needs a sign-up form ad on Facebook, a fresh TikTok campaign and a LinkedIn ad built from a post the client already published. She wants to know how much of this she could build from Claude.

According to Windsor.ai's listing, the Windsor.ai for Social Ads plugin can create different things on each platform:

- Meta Ads: campaigns, ad sets, ads, lead forms, and website, lookalike and customer list audiences.
- TikTok Ads: campaigns, ad groups and ads.
- LinkedIn Ads: company list audiences, and ads from existing posts.

All three of her tasks appear there. The sign-up form is a Meta Ads lead form, the TikTok campaign can be created with its ad groups and ads, and the LinkedIn ad qualifies because it starts from an existing post.